**Where the reviewer reads the inputs of a Claude app eval**

An eval for a Claude-powered application starts from a set of input cases, and the application's owner has to approve that set before grading is designed. In the Claude API skill's build-eval workflow, the place where the cases are shown follows from one aim: the owner must actually read them.

The first candidate is whatever the owner already uses to look at prompts and transcripts. That may be an existing viewer, a notebook they like or a house convention for markdown. Matching it is preferred over introducing a new format.

When no such habit exists, the shape of the data decides. Cases already stored as rows in the workflow's results format can be passed to the report builder, and the owner opens the `report.html` file that comes out. Everything else defaults to a markdown file. That file begins with an overview table whose columns are `id`, `tags`, `expected` and the path of any attached file. After the table, each case has a section of its own with the input text inside a fenced block.

One option is excluded: an ad-hoc HTML page written for the occasion. Case text may appear as HTML only through the report builder, which escapes it, sanitizes it and sandboxes it. A developer who does not route through the builder stays in markdown.

Whichever format is used, the review has an extra item when the inputs were drawn from production data. The owner is then asked to confirm that this exact set of cases may live in the application's repository, and that confirmation is part of approving the inputs.